**Design question: should all inputs go in up front, or can a Claude Managed Agents session be fed as it goes?**

Either approach works, and you can mix them. Claude Managed Agents, which is in beta, accepts files at two moments. At creation, you list them in the `resources` array passed to `client.beta.sessions.create()` in Python. Once the session is running, you use the session resources API, where `file` below is the object returned by a Files API upload:

```python
resource = client.beta.sessions.resources.add(
    session.id,
    type="file",
    file_id=file.id,
)
```

Plan around the cap: each session supports a maximum of 500 files. Amazon Bedrock sessions receive files without the Files API, so the upload-and-mount flow described here is not how they work.